**Q: Can someone walk me through the block indexes of a Claude web search stream, start to finish? I'm building a progress indicator.**

Anthropic's Messages API example, in which Claude Opus 5.6 is asked about New York City's weather, runs in this order within a single request:

- Index 0 is opening text: "I'll check the current weather in New York City for you."
- Index 1 is the search call, a `server_tool_use` block.
- Index 2 holds the results, a `web_search_tool_result` block.
- Index 3 is where the answer text starts.

The answer's first block is not the last one, because the final `content_block_stop` has index 17. After it comes `message_delta` with `stop_reason` `"end_turn"`, and then `message_stop`. These index numbers come from one response, so drive your indicator from block types and finish it on `message_stop`.